Higher cost, slower processing and reduced effectiveness from Claude are what a developer can expect when prompts to the Claude API grow very long. Beyond those three drawbacks sits a hard cap on prompt length, which a big document might exceed. All four are limitations of including a whole document in the prompt, the approach called prompt stuffing. Retrieval Augmented Generation (RAG) is the alternative that sends only the most relevant chunks of the text.